Tomás, a former paramedic now in his first year of law school, has old Criminal Law finals scattered in different forms: two PDFs, one he copied into a notes file, and a folder on his laptop. He wonders whether he must retype his course details and convert everything first.

With the exam-forecast skill in the claude-for-legal law-student plugin, he does not. The skill starts by loading the plugin's configuration file:

```
~/.claude/plugins/config/claude-for-legal/law-student/CLAUDE.md
```

From it, the skill reads the class, professor, exam format and the syllabus, if one was captured. It then takes past exams as PDF, pasted text or file paths, so each of Tomás's forms works. He can optionally supply the current class syllabus, which the skill uses to see what has been covered to date.